Optiver writes almost all of its software in C++, but one large options trading system was written in C, an older language, and couldn't easily share code with the rest of the firm. The trading firm decided to rewrite that system in C++. Teams could then build on each other's work instead of maintaining separate versions of the same code, and engineers joining Optiver would find one familiar language everywhere.